**Worked example: finding a batch whose `id` was not saved**

A developer submitted a Message Batch, a group of Messages requests processed asynchronously by the Claude Message Batches API. Her script exited without storing the create response, so she lacks the `id` needed for polling.

**Recovering the identifier.** The create response is one of two places that provide the `id`. Listing batches is the other. The list endpoint covers every Message Batch in her Workspace and paginates its output. With the Anthropic Python SDK she does not manage pages herself, because iteration fetches further pages whenever they are needed:

```python
import anthropic

client = anthropic.Anthropic()

for message_batch in client.messages.batches.list(limit=20):
    print(message_batch)
```

**Checking on the batch.** Having spotted the right one, she passes its `id` to the retrieval method, which corresponds to `messages/batches/retrieve`. The Claude Console would show her the batch's state as well.

```python
message_batch = client.messages.batches.retrieve(
    "msgbatch_01HkcTjaV5uDC8jWR4ZsDV8d"
)
print(message_batch.request_counts)
```

**Reading the tally.** Suppose this illustrative batch of 10 requests has ended with these counts:

```json
{"processing": 0, "succeeded": 7, "errored": 0, "canceled": 0, "expired": 3}
```

The `processing` field counts unfinished requests, and the other four count requests by result type. Three requests are `expired`: the batch's 24-hour expiration arrived before they could be sent to the model. Had they been `canceled`, the cause would have been a user canceling the batch before they were sent. She pays for those requests in neither case.